# Review questions for a commerce-agents merchant backend

These questions test a backend written for Anthropic's commerce-agents repository, where a *family* is a product with options, a *variant* is one purchasable combination, and merchant writes are staged in a ledger before a person approves them.

**A shoe comes in eight colors and fourteen sizes. How is it served?**
As eight families of fourteen. A matrix too big for the `max_fenced_chars` cap on a details result is split into one family per leading option.

**What happens when a promotion names a family id?**
It becomes one line per variant. Every line has its own before and after values, and every line counts against the items-per-change limit.

**Can a description be edited on a single variant?**
A content edit may name either id, and on a family id it changes the shared content. A backend whose variants share the family's content fields refuses those fields on a variant, which is what the retail example does.

**What if a price changes between staging and apply?**
The `live_value` lookup given to the ledger at apply returns the current value. The stale change is refused, with a note to re-stage from that value.

**An ad channel reports no revenue. Is zero acceptable?**
No. Campaign spend or revenue that a channel does not report is `None`. The same holds for missing traffic, conversion rate or average order value in the business snapshot, and an unavailable metric series is returned empty. A short note gives the reason.

**Where do wider gaps go?**
Store-wide ones, like a short order history, go in the merchant context's `limitations` list as a source plus one clause. When the platform lacks inventory-alert or order-issue objects, the backend derives only the computable kinds from stock and orders. The pricing context's `min_price_basis` identifies the floor as item cost or store rule.